**Set the size limit on tool output before the first send**

The safe moment to limit a tool's output is between running the tool and sending the `tool_result` to the Claude API for the first time. After that, earlier content has to be replayed unchanged for preserved thinking to verify. Clients that still want to prune on their side should do it only at a declared boundary, and the prune must be a pure function of the growing history. Truncation applied to earlier turns outside those terms is diagnosed as `tool_results_rewritten`, with kind `blocks_modified`.